To get security recommendations for a Claude Managed Agents (beta) agent without having anything modified, use a check that only reports. You receive a list of settings that should change, each with a recommended value, plus the questions left for you alone and an account of what went unread. Applying the changes is not part of the check. In Claude Code, the bundled `claude-api` skill offers this as `/claude-api managed-agents-secure`, based on the guide "Secure your Managed Agents deployment".